**The Admins page and tenant-level access in Claude for Government**

The Admins page of the Claude for Government tenant admin portal controls who has access to that portal. Tenant-level access is granted there by someone who is already a tenant administrator. A person who needs that access asks one of the existing tenant administrators to add them to the list on this page.